**How to be asked every time Claude uses a connector tool**

Someone who wants to sign off each time Claude calls a connector tool has two settings to get right. Choosing **Always allow** for the tool would make Claude skip the question, and the **Auto** permission mode would let Claude proceed unless an automated check flags the action as risky. New conversations can begin in **Auto**, so the message box deserves a look first. The combination that yields a question on every use is the tool permission **Needs approval** with the permission mode **Manual**.